How many candidate hashes should be computed per record? A developer maintaining a public library's catalog assistant always computed just one, in the newest format, and some valid Anthropic access records failed. For Claude Platform's Access Transparency transparency log (beta), the event's optional string fields decide which leaf versions (field sets marked by a leading byte) to rebuild. A version qualifies only if it includes every optional field that the served event has as a string.

An event without optional fields qualifies for both `0x01` and `0x02`: identical JSON, a different first byte, and so a different hash. An event with a string `user_profile_id` qualifies for `0x02` alone. In Python:

```python
OPTIONAL = {0x01: set(), 0x02: {"user_profile_id"}}
present = {f for f in ("user_profile_id",) if isinstance(event.get(f), str)}
versions = [v for v, fields in OPTIONAL.items() if present <= fields]
```

The event verifies when its inclusion proof, the evidence that a leaf is in the log, matches any one rebuilt leaf hash.